Claude Platform on AWS does not let a developer configure workspace geo, the data residency setting that determines where data is stored at rest and where endpoint processing such as image transcoding and code execution occurs. This limit holds for the Messages API and for Claude Managed Agents alike. Managed Agents sessions on the platform run with a workspace geo of `"us"`, which is currently the only workspace geo available.